The Claude Partner Network reseller program, in which partners sell Claude to their own customers, began with nine partners in Japan and Korea and was planned to grow. In the announcement that introduced it, Anthropic wrote: "In the coming months, we'll add more partners and countries to the reseller program."